`stop_reason` is set on each successful Claude Messages API response, and it holds one of nine values that say why generation ended. Eight of them are `end_turn`, `max_tokens`, `stop_sequence`, `tool_use`, `pause_turn`, `refusal`, `model_context_window_exceeded` and `schema_enforcement_failed`. The ninth, `server_timeout`, is in beta. The field describes requests that the API processed. When processing itself fails, the caller gets an error, which is a separate signal from a stop reason.